**Q: We run long Code tasks over SSH on a third-party deployment of Claude Desktop. What happens if I restart the app, or if Claude Code dies on the host while I'm at lunch?**

Claude Desktop v2.42304.0 (2026-10-15) addressed both cases for third-party (3P) deployments, with different platform coverage. For app restarts, it added support in the macOS and Linux apps for SSH sessions carrying on across the restart. For a lost process, it added automatic recovery on every platform: when Claude Code on the host is lost mid-task, the app restarts it and continues the task, even with nobody at the computer. That recovery applies while the app is running, so leave Claude Desktop open when you step away.